**Work that remains after a release is live**

Once a deploy has reached production, four tasks are still open: confirming that metrics are nominal, updating the release notes or changelog, notifying stakeholders, and closing the tickets related to the release. Each one appears as a checkbox, in that order, under the Post-Deploy heading of the template used by the `/deploy-checklist` skill. Anthropic ships that skill in the Engineering plugin of its knowledge-work-plugins repository on GitHub.